**Q: Will last quarter's chat and Cowork usage get moved into Chat and Cowork unified once our Team members get the new experience?**

History isn't relabeled. For each member, data under Chat and Cowork unified begins on the day that member first gets access to the new unified Claude experience, the version of Claude that joins chat and Cowork in one conversation. Whatever the member used before that day remains where it was originally reported, under Chat or under Cowork. A report covering a period that spans the change will have the member's earlier usage on the older lines and the later usage on the unified line.